Console-created `environment_variable` vault credentials in Claude Managed Agents are header-only by default. The API differs: omitting `injection_location` there enables both header and body. If a client sends the secret in a form or JSON body field, the opaque placeholder standing in for it passes through literally, and the service rejects it with its own authentication error. Tick body injection in the Console form, or `POST` the credential with this payload:

```json
{ "injection_location": { "body": true } }
```